**Our cluster is Kubernetes but not GKE. How do I stop one session's sandbox in self-hosted Claude Managed Agents without wiping its workspace?**

Remove the pod and leave both the `sandboxclaim` and `sandbox` objects alone, because the `/workspace` volume is deleted along with them. Outside GKE, the lookup begins with the `sandboxclaims` that carry the session's label. After pausing the session's agent, run:

```bash
SANDBOX=$(kubectl -n cma get sandboxclaims \
  -l anthropic.com/session-id=sesn_local_011CZkZAtmR3yMPDzynEDxu7 \
  -o jsonpath='{.items[*].status.sandbox.name}')
POD=$(kubectl -n cma get sandbox "${SANDBOX:?}" \
  -o jsonpath='{.metadata.annotations.agents\.x-k8s\.io/pod-name}')
kubectl -n cma delete pod "${POD:-${SANDBOX:?}}" --grace-period=1
```

Substitute your own session ID. The claim's status yields the sandbox name, and the sandbox's `agents.x-k8s.io/pod-name` annotation yields the pod name where the two differ. If `POD` comes back empty, the delete falls back to the sandbox name.